**Why a Claude Enterprise organization might lack label blocking**

Two reasons explain why an organization on a Claude Enterprise plan might not have the option to block Microsoft Purview sensitivity labels. First, the rollout was gradual as of November 18, 2026, so some organizations were set to receive it later. Second, certain organizations are excluded, among them those with HIPAA-ready configurations. Both limits come from Anthropic's announcement of the public beta of sensitivity label blocking, which keeps Claude from reading labeled Microsoft 365 files and email on a best-effort basis.